**From Claude Haiku 4.5 to Claude Opus 5.6: two surprises**

A chat application that leaves Claude Haiku 4.5 for Claude Opus 5.6, adopting adaptive thinking on the Claude API as it goes, can see two changes unrelated to effort. Past thinking now counts as billed input, because Claude 4.6 and later models retain earlier thinking blocks in the context, while Claude Haiku 4.5 strips them. The thinking text is also empty, which is the default on Claude 4.7 and later models. Setting `display` to `"summarized"` brings thinking text back.